**Beginner question: do I have to write my own pagination loop for Claude's usage and cost analytics?**

Only if you call the API with curl. For the beta Usage and Cost Analytics endpoints (`/v1/organizations/analytics/usage` and `/v1/organizations/analytics/cost`), Anthropic's SDKs and the `ant` CLI retrieve later pages for you. Two languages do it through a named method: `pagingEachItem()` in PHP and `auto_paging_each` in Ruby.

With curl, look at two response fields. `has_more` tells you whether another page exists, and `next_page` holds the cursor for it. While `has_more` is true, send the request again with all the original parameters unchanged and the cursor added:

```
GET /v1/organizations/analytics/usage?starting_at=<start>&group_by[]=model&page=<next_page>
```

Stop when `has_more` is false.